**How an object becomes unreadable during migration**

An Agent Sandbox object that was never stored as `v1beta1` can be neither read nor deleted once `v1alpha1` disappears from a GKE cluster. Kubernetes performs no check for such leftovers when `v1beta1` is recorded as the sole stored version. For that reason, the self-hosted Claude Managed Agents move requires completing the cluster-wide patch loop (step 4) before changing the CRDs' `storedVersions` (step 5).